The Claude Security plugin has three requirements. It needs Claude Code with the plugin installed, and Python 3.9 or newer on `PATH`. It also needs a git checkout for two of its jobs, scanning changes and suggesting patches. A whole-repository scan is the exception to that last requirement and works without a git checkout.